Zoom's Device Authorization Flow is the OAuth flow meant for devices that have no browser, such as smart TVs, kiosks and IoT devices, and for devices with limited input capabilities. According to the Zoom plugin's OAuth flows guide, the user gives approval on a separate device, such as a phone or computer. The flow's grant type is the following string:

```
urn:ietf:params:oauth:grant-type:device_code
```